**I'm on Claude Models on Google Cloud (Anthropic managed) and want to add an OpenTelemetry destination from the terminal. I assume step one is `ant auth login`?**

Skip that step. On Claude Models on Google Cloud (Anthropic managed), you manage telemetry destinations (the OTLP endpoints that receive API spans) with your Google Cloud credentials, whether you go through the SDK, the CLI, or raw HTTP.

With the `ant` CLI, leave `ant auth login` alone and also clear other CLI credentials, such as `--profile` and `ANTHROPIC_API_KEY`.

If you'd rather use cURL or another HTTP client, build your requests on the base URL for organization-level routes. That URL ends in `/claudeOrganization/invoke`.